**Q: Does Claude in Word report anything about the document I have open?**

A few properties, through the metrics that Claude for M365 sends to Anthropic. They say whether the open file is the sample file that opens when the add-in is installed, and whether the file is read-only.

In Word, the metrics also give the file's Track Changes setting and the kind of list edit Claude attempted. That edit is recorded as one of three kinds: a new bulleted list, a new numbered list, or an item added to a list. Before sending metrics, the add-in removes a list of fields that includes file names and connector names.